Someone who wants to learn to work with AI, Codex, Claude, agents, MCP, SaaS or automations is the intended user of one component of AI School by MakeBox, a plugin in the Claude marketplace. Its two jobs are bringing a learner on board at the school and then guiding that learner along a personal learning path. The component is school-mentor, the first of two entries in the listing with that name.